**What shows up in tracing when a batch of summaries is processed**

Send a large set of summarization requests to the Claude API as a Message Batch, and tracing data follows as the API works through them. The December 10, 2026 release notes warned that the number of spans can be high for a big batch. They also stated that the Full content setting puts the requests' prompts and replies into those spans. To find them, look for the span name `anthropic.messages.create`.